# How to export OpenTelemetry data from Claude Tag channels

Claude Tag channel sessions are Claude Code cloud sessions. These steps apply to sessions in Anthropic-hosted environments.

**1. Find the right environment.** Make every change on the shared environment that the channel uses, meaning the one set as your organization's default or the one pinned to the channel. Both allowlist edits and environment-variable edits belong there.

**2. Add the telemetry variables to that environment.** An environment's variables configure only the sessions that run in it, and they are the route that reaches Claude Tag. Use keys and values such as these, with an `https://` endpoint on port 443:

```text
CLAUDE_CODE_ENABLE_TELEMETRY=1
OTEL_METRICS_EXPORTER=otlp
OTEL_LOGS_EXPORTER=otlp
OTEL_EXPORTER_OTLP_PROTOCOL=http/json
OTEL_EXPORTER_OTLP_ENDPOINT=https://collector.example.com:443
OTEL_METRICS_INCLUDE_ENTRYPOINT=true
```

Leave credentials out. Every user of the environment can read these values, so a collector token in `OTEL_EXPORTER_OTLP_HEADERS` would be visible to all of them.

**3. Keep the entrypoint line.** `OTEL_METRICS_INCLUDE_ENTRYPOINT` defaults to false. Setting it to `true` adds the `app.entrypoint` attribute, which records how a session was launched, to metrics and events. Claude Tag sessions report the value `claude-in-slack`.

**4. Allow the collector's domain if needed.** When the environment's network access level doesn't reach `collector.example.com`, add that domain to the same shared environment's allowlist.

**5. Restart after an allowlist edit.** A session that is already running keeps exporting without the updated allowlist. Send `@Claude !restart` in the channel.

**6. Confirm.** Filter your backend on `app.entrypoint` equal to `claude-in-slack` and look for incoming data.